**"Also shipped this week: December 7–11"**

"Also shipped this week: December 7–11" is a changelog post that Anthropic published on December 12, 2026. It announced two groups of changes. Developers could now pick up where they left off in Claude Code, Anthropic's coding tool. Admins received new controls covering both Claude Code and Claude Desktop on third-party (3P), the setup in which Claude runs through a provider that the organization picks, such as Amazon Bedrock.